If you extend the Claude Tag Custom Gateway sample with a shared-secret check, such as an extra header, the README's advice is to avoid `==` and use `hmac.compare_digest` for the comparison. The sample as shipped has no manual secret comparison, since it compares claims only on signature-verified data via the JWT library. Its config holds no secrets either: what appears there is the name of an environment variable, and the downstream credential is read from that variable.